**Which batched Claude requests go unbilled**

Not every request in an ended Message Batch returns a message. A request can hit an error, the user can cancel the batch before the request is sent to the model, or the batch can expire first. The Message Batches API bills none of those three outcomes, and it labels them `errored`, `canceled` and `expired`. The fourth and remaining outcome is a successful request whose result carries the message, labeled `succeeded`.